**Decommissioning an agent's ticket-system access. I removed the MCP entry from the agent. Anything left?**

Yes, most of it. Ending access under a workload authorization grant (beta, self-hosted Claude Managed Agents) takes four steps:

1. Remove the MCP server's entries and toolsets from the agent and from every subagent that any of its versions lists. New calls fail, though a running call can finish.
2. Have the authorization server refuse those agents and revoke their tokens.
3. Restart your servers. Until all have restarted, a held token works again if the entry returns.
4. Revoke any other vault credential for that MCP server where it was issued.

Leave the `wag` credential and vault in place. The agent's author isn't stopped and can still use other allowed agents.